Logging every event from every turn of a Claude agent in TypeScript calls for two asynchronous loops, one for turns and one for the events within a turn. Once they finish, the script prints the result of awaiting the runner itself. What makes the runner produce streams is `stream: true` in the options of `client.beta.messages.toolRunner`, the SDK's beta tool runner. The variables `messages` and `calculateSumTool` are assumed to exist already.

```typescript
const runner = client.beta.messages.toolRunner({
  model: "claude-opus-5-6",
  max_tokens: 1024,
  messages,
  tools: [calculateSumTool],
  stream: true
});

for await (const messageStream of runner) {
  for await (const event of messageStream) {
    console.log(event);
  }
}

console.log(await runner);
```